**I'm writing a "blank out this agent" helper for Claude Managed Agents. My plan is to send `null` for the name, description, prompt and model. Will that work?**

Only for half of them. Those four are the agent's scalar fields: `model`, `system` (the system prompt), `name` and `description`. An update through `POST /v1/agents/{id}` replaces whichever of them it supplies, but `null` clears just two, `system` and `description`. You can swap `model` and `name` for new values, and you cannot clear either one.

A valid body for your helper looks like this:

```json
{
  "name": "Untitled agent",
  "system": null,
  "description": null
}
```

That request replaces the name, removes the prompt and the description, and keeps the stored `model` because the field is omitted.